An analyst tool at a general-interest magazine drops unfinished runs from its evaluation script, then ranks Claude models on what remains. A reporter who receives no report still has an unanswered question, so the developer should also compute a score that counts those runs as 0.

Anthropic reports DeepResearch Bench II, a rubric-graded research benchmark, both ways. On the 44 tasks that every setting answered and the judge fully graded, Claude Opus 5.5 and Claude Fable 5.1 at `high` effort led Claude Sonnet 5.5. Across all 50 tasks, with refused or stopped attempts counted as 0, the scores were:

- Sonnet 5.5 at `high`: 56.8%
- Opus 5.5 at `medium`: 54.6%
- Fable 5.1: 54.7% at `low`, 56.6% at `medium`, 57.0% at `high`

The measurable lead disappeared. Relative to Sonnet 5.5, Opus 5.5 scored -2.2 points (95% interval -7.6 to 3.2), and Fable 5.1 at `high` scored +0.2 (-5.5 to 5.9).